Per-request token budgets are how an earlier Claude model without adaptive thinking can still reason before replying. Every Messages API call carries its own `budget_tokens` number, and the model's thinking, done against that number, comes ahead of the answer. A model that offers adaptive thinking has no need for this mechanism, and models from Claude 4.7 onward refuse it. Claude Platform calls the mechanism extended thinking and lists it as a deprecated setting for earlier models.